**Decision guide: what to do after Claude delivers your first company digest**

Claude has read your connected channels and produced a newsletter as an artifact, such as an interactive HTML publication. The next move depends on what you need.

| What you need | What to do |
|---|---|
| More depth and more pages | Ask Claude to expand it into a full online publication |
| Data and trends visible at a glance | Ask Claude to add Chart.js visualizations |
| A paper copy | Convert the digest to PDF for printing |
| A short version in Slack | Ask Claude to post a condensed version to Slack |
| Readers viewing the artifact itself | Share the link; invitees need a Claude account |
| A Skill based on your preferences | Give feedback and ask Claude to create one |

**Choose expansion** when a single digest is too thin. Tell Claude to include more channels in its search and to give every department a clickable section of its own, containing full articles, deeper analysis, charts, pull quotes and context.

**Choose charts** when the numbers deserve more attention. Name the metrics and the chart types in a follow-up prompt:

```
Add Chart.js visualizations: customer sentiment (positive vs issues,
4-week trend), engineering velocity (features shipped per week),
pipeline breakdown by stage with values. Use line charts for trends,
bar charts for comparisons.
```

**Choose a custom Skill** once experience has shown you how you like the content formatted and which channels work best for sourcing information. At that point, give Claude your feedback and ask it to create the Skill.